The bill and the console identify which Claude API offering on AWS a team has. Charges that appear as native AWS service usage, with management in the Amazon Bedrock console, point to Claude in Amazon Bedrock. AWS Marketplace billing combined with management in the AWS Console and the Claude Console (`platform.claude.com`, entered by way of the AWS Console) means Claude Platform on AWS.